An operations manager runs a mixed team of engineers and marketers who already plan everything in one shared workspace. She is looking for an example of a company that lets people hand work to an AI without leaving that workspace.

Notion is such an example in Anthropic's April 8, 2026 announcement of Claude Managed Agents. According to Anthropic, Notion lets teams delegate work to Claude directly inside their workspace, and at the time of the announcement this was in private alpha inside Notion Custom Agents. Engineers use it to ship code, while knowledge workers use it to produce websites and presentations. Anthropic also says that dozens of tasks can run in parallel while the whole team collaborates on the output.